A ski resort's guest app handles "Is the summit lift open?" correctly, yet a question covering lifts, snow depth and rental availability leaves two requests unanswered. The Python code grabs the first tool request in Claude's reply and ignores the rest.

Those are parallel tool calls: one Claude API response containing several `tool_use` blocks. A hand-written loop handles them by walking all of `response.content`, producing one `tool_result` for each request, and then appending two messages, namely the assistant's content and a single user message with every result. Here `run_tool` is the resort's dispatcher:

```python
tool_results = []
for block in response.content:
    if block.type == "tool_use":
        result = run_tool(block.name, block.input)
        tool_results.append({
            "type": "tool_result",
            "tool_use_id": block.id,
            "content": json.dumps(result),
        })

messages.append({"role": "assistant", "content": response.content})
messages.append({"role": "user", "content": tool_results})
```

Both `append` calls sit outside the `for` loop, so all three answers travel together in the next `client.messages.create` request.